**Q: How can I see which of our Slack workspaces are set up for Claude Tag, or check just one of them?**

List Slack Workspaces in Anthropic's beta Organization API covers both:

```
GET /v1/organizations/claude_tag/slack_workspaces
```

On its own, the request returns the set-up Slack workspaces your organization owns, newest first by `created_at`. To check a single workspace, pass `slack_workspace_id` with its Slack identifier; `data` then holds that workspace, or comes back empty when the workspace is not set up. Workspaces in a Slack Enterprise Grid behave differently: a workspace of a Grid your organization has connected returns 404 until it is set up.